**Migration guide: turning on streaming in a Python agent built on the Claude SDK Tool Runner**

This guide assumes a Python agent that uses the Tool Runner (beta), offers a `write_file` tool and the `web_search` server tool, and has so far made non-streaming requests.

**1. Leave the schemas alone.** The Python Tool Runner derives each tool's JSON schema from the function signature, so there is none to edit. The runner does the same from Zod schemas in TypeScript, annotated classes in Java, `jsonschema` struct tags in Go and `BaseTool` subclasses in Ruby.

**2. Expect a stall if only streaming is switched on.** The Claude API buffers and validates every tool-input parameter before emitting fragments of it, so a large file body can leave the stream silent for minutes.

**3. Confirm that the client can handle invalid JSON.** The fix in the next step drops that validation. Without such handling, skip it.

**4. Enable eager input streaming on each user-defined tool.** This is the recommended default for `client.messages.stream(...)`, `stream=True` and a tool runner with streaming on. In Python, `@beta_tool(eager_input_streaming=True)` passes it through. In raw JSON the field stands outside `input_schema`:

```json
{
  "name": "write_file",
  "description": "Write text to a file",
  "eager_input_streaming": true,
  "input_schema": {
    "type": "object",
    "properties": {
      "path": {"type": "string"},
      "contents": {"type": "string", "description": "Full file contents"}
    },
    "required": ["path", "contents"]
  }
}
```

**5. Skip the exceptions.** `web_search`, like `code_execution` and `mcp_toolset`, is a server tool, and the field is not valid there. Code paths that remain non-streaming should omit it too, since it is ignored.

**6. Write the handler for the standard events.** The sequence is `content_block_start`, repeated `input_json_delta`, then `content_block_stop`, with or without the flag. Eager delivery brings the first fragment immediately and makes fragments longer.